**Saving context during codebase searches in Claude Code**

Saving context while searching a codebase was the stated aim of a subagent that shipped with Claude Code 2.0.17. The release note reads: "Powered by Haiku it'll search through your codebase efficiently to save context!" The subagent that carries out this search is named Explore, and it first appeared alongside the addition of Haiku 4.5 to Claude Code's model selector.